**Per-message effort and the cached prefix**

Per-message effort is the Claude API beta (select models) that changes effort mid-conversation while keeping the prompt cache usable. The new level is delivered in a `system` message appended to `messages`:

```json
{"role": "system", "content": [], "output_config": {"effort": "low"}}
```

Nothing ahead of that message is edited, and the request's top-level effort value is not touched. The cached prefix, meaning the earlier part of the request already stored by prompt caching, therefore continues to match on the request that carries the change.